Ground operations supervisors at a regional airline need 26 documented procedures, from de-icing handoffs to lost-baggage follow-up. The developer plans to attach all of them to every call that the app makes to Claude.

That plan exceeds a limit. The procedures are packaged as Agent Skills (directories containing `SKILL.md` and any bundled files), and a single Claude API request supports a maximum of 20 Skills.

Two approaches are worth considering when a role needs more. One is consolidation: narrow Skills merge into broader ones, provided that evaluations confirm equivalent performance. The other is routing: the application sends each request to a different Skill set based on task type, so ramp questions carry ramp Skills and baggage questions carry baggage Skills. Staying at or under 20 does not guarantee good selection, so the team still measures recall accuracy with its evaluation suite.